`repl_run.py`, in the `buddy/scripts/` dev loop tooling of the Cardputer Buddy bundle, executes a one-shot REPL (read-eval-print loop) command on a Cardputer-Adv. The code to run goes in its `--script` option, and `<PORT>` is the device's port. The `cardputer-buddy` skill in Anthropic's cwc-makers plugin illustrates it with a command that prints the contents of `/flash`:

```bash
python3 buddy/scripts/repl_run.py --port <PORT> --script "import os; print(os.listdir('/flash'))"
```